**Our reviewers can open current EFS case files but can't see previous versions. What's missing from their policy?**

They need `s3:GetObjectVersion` and `s3:ListBucketVersions`. Scope both the same way as the base read access.

For an Enterprise Frontier Safeguards (EFS) bucket, that base access lives in the users' own IAM policies: `s3:GetObject` under `transcripts/` and the review folders (`review-cases/`, `review-responses/`, `review-summaries/`, `review-notices/`), `s3:ListBucket` restricted to those folders with an `s3:prefix` condition, and `kms:Decrypt` on the bucket's key.

While editing, avoid granting S3 actions on any other folder. The key these users can decrypt with is the same one that encrypts the retained data files.